**Q: I ran `claude mcp add` once and figured the server would be available everywhere. But Claude doesn't have the tools in my other projects, and my coworkers don't see them either. What did I miss?**

The `--scope` option. By default, Claude Code saves an MCP server at local scope, which covers only you in the current project. Use `--scope user` to have the server in all your projects, or `--scope project` to share it with everyone who clones the repository through `.mcp.json`. A scope is fixed once added, so remove the server with `claude mcp remove` and add it again:

```bash
claude mcp add --scope user rooms -- \
  uvx --from "mcp[cli]==2.4.0" mcp run /path/to/server.py
```

For the team, run the command with `--scope project` in the repository's root folder, use a relative path, and commit `.mcp.json`.